A usage spike shows up on the dashboard of a freight brokerage's security team, but the chart can't say who did what. The dashboard is fed by aggregates, which is what the Claude Enterprise Analytics API and the Claude Code Analytics API report. The developer supporting the team needs individual events with an actor and a timestamp.

The Compliance API answers that different question. It returns per-event records for security, legal, and compliance teams. Any key with the `read:compliance_activities` scope can read its Activity Feed:

```bash
curl --fail-with-body -sS \
  "https://api.anthropic.com/v1/compliance/activities?limit=1" \
  -H "x-api-key: $ANTHROPIC_COMPLIANCE_ACCESS_KEY" \
  -H "anthropic-version: 2026-10-21"
```

The response's `data` array holds `Activity` records. A `claude_chat_created` event, for example, carries `created_at`, `type`, and an `actor` with the user's `email_address`. The two API families use different keys and are provisioned separately, so the dashboard's analytics key is not the one to use.